**Key set refresh for Claude Managed Agents grants**

A key set refresh means fetching the keys at the customer issuer's `jwks_uri` again. An authorization server that accepts workload authorization grants, the signed JWTs that identify Claude Managed Agents agents, needs it because Anthropic rotates the signing keys. Two triggers apply: refresh regularly, and refresh whenever a grant's header has a `kid` (the identifier of the signing key) that the server doesn't recognize. Grants are a beta feature available by request.